A Java service that makes a fresh agent for each incoming request has fallen into a Claude Managed Agents (beta) pitfall. Request handlers should start sessions using an agent ID saved earlier, since an agent persists once created. When programmatic provisioning is required, a production system does it during setup. The call to move out of the handler is the Anthropic Java SDK's `client.beta().agents().create`.